A group DM with Claude Tag, the Claude agent that works in Slack, uses the connections an admin set for the workspace and the organization. Work done there is attributed to the agent's own accounts, the same attribution a channel has. This differs from a one-to-one DM, which runs on the person's own claude.ai connectors. Group DMs are best for shared work among a few people who don't have a channel for it.